A local historian has transcribed about 450 pages of parish letters. In December 2023 she wonders whether an AI model could take in the whole collection at once or whether she would have to cut it into pieces.

Anthropic's December 6, 2023 article "Long context prompting for Claude 2.1" gives her a figure to compare against. It described the recently launched Claude 2.1 as Anthropic's state-of-the-art model and said it offered a 200K token context window, meaning the amount of text the model could work with at one time. Anthropic put that at the equivalent of around 500 pages of information, somewhat more than her page count. The article also carried a caution: Anthropic called the window powerful but said it required some careful prompting to use effectively.